# Questions and answers: pull requests to the Anthropic SDK for Python

These answers reflect CLAUDE.md, the guide for human and AI contributors in the anthropics/anthropic-sdk-python repository.

**I noticed an unrelated bug while working. Can the fix ride along?**
No. The guide's rule is "One logical change per PR." An unrelated fix goes elsewhere, and so do formatting and incidental `uv.lock` changes.

**What must the description contain?**
Three things are required. It explains what was wrong and shows a before-and-after example, it says what changed, and it tells the reader how the author knows the change works.

**My later commits widened the change. Is the original description enough?**
It is not. CLAUDE.md asks authors to keep the description current by updating it when later commits change the scope.

**Is there anything to flag beyond those three parts?**
Yes, the guide lists three kinds of thing to call out. They are behaviour changes, wire-level changes (changes to what is sent or received over HTTP), and cross-SDK divergence (places where this SDK differs from the other SDKs).

**Does a behaviour change end with the Python repository?**
It does not. Contributors are told to port behaviour changes to the other SDKs. The pull requests opened there are the sibling pull requests, and the guide asks contributors to link them.